# Briefing: Zoom's Webhook, WebSocket and Rivet Samples

**Where the list lives.** The partner-built Zoom plugin in Anthropic's knowledge-work-plugins GitHub repository (`partner-built/zoom-plugin`) carries a curated catalogue of Zoom's official sample repositories in `skills/general/references/community-repos.md`. The catalogue sorts repositories from github.com/zoom by product or SDK. Meeting SDK and Video SDK come first, followed by REST API and Webhooks, the two groups covered in this briefing.

**Webhooks.** Four official samples make up the Webhooks group. The Node.js receiver for Zoom webhooks is `webhook-sample`. A listener written in Go with Fiber is published as `Go-Webhooks`. For storage, `webhook-to-postgres` saves webhooks in PostgreSQL. Custom header auth and webhook validation are combined in `zoom-webhook-verification-headers`.

**WebSockets.** The WebSocket samples are filed under REST API rather than Webhooks. A connection demo is in `websocket-js-sample`, and `websocket-redis-example` shows WebSocket with Redis.

**Rivet.** Rivet is Zoom's API library, published as `rivet-javascript`. It is also filed under REST API, although webhooks are one of its three parts, alongside auth and the API itself. The related `rivet-javascript-sample` is a Rivet standup bot.

**Application samples.** Two other REST API entries show applications. The unified build flow is showcased in `task-manager-sample`, and `sample-registration-app` demonstrates webinar registration with rate limits.